"Switch to Annual" is a button in the Billing settings of a Claude Team plan that is billed monthly. In those settings, a banner confirms the current monthly plan. An Owner or Primary Owner clicks "Switch to Annual" to begin changing the Team plan from monthly to annual billing, and then reviews the total cost on a confirmation screen.